**Configuration review: a Claude Tag connector behind a self-hosted Agent Proxy on Google Cloud**

*Proposed setup.* A team runs Claude Tag sessions in a self-hosted environment. Its self-hosted Agent Proxy, which adds credentials to session requests, runs on Google Cloud. A monitoring API key comes from the proxy's secrets file, and other calls use the proxy's own cloud identity. The author's summary reads: "None of these credentials can ever reach Anthropic."

**Comment 1: the reference is entered correctly.** On the custom connector form, **Use secret references from your self-hosted agent proxy** is selected, and the entry's id is in the **Secret reference** column for the header value. Anthropic therefore stores the reference rather than the API key.

**Comment 2: check `allowed_hosts`.** A secrets-file secret, or a Google Cloud ID token the proxy creates, stays away from Anthropic only if the entry's `allowed_hosts` contains no Anthropic host and no response gives it to the session. Please confirm the host list.

**Comment 3: "never" is too strong.** A response can hand the value to the session. The monitoring service could repeat the key in a reply, or a call using the proxy's cloud identity could return it. What the session reads can reach Anthropic, such as through its transcript.

**Comment 4: the cloud identity has the same exception.** The proxy can sign requests or get tokens as its own identity on AWS or Google Cloud, and it doesn't send that identity's credentials to Anthropic. That changes if a service repeats a token, or a call using the identity returns credentials, in a response to the session.

*Requested wording.* "These credentials aren't sent to Anthropic unless an entry's `allowed_hosts` includes an Anthropic host or a response gives them to the session."